**Q: For a remote MCP server over HTTP, I assume I create one transport at startup and reuse it for all requests?**

No. The Streamable HTTP pattern in the Node/TypeScript guide of Anthropic's mcp-builder skill (anthropics/skills), which covers SDK v1 and is only for projects already on v1, creates a new `StreamableHTTPServerTransport` for each request. Doing so keeps the server stateless and prevents request ID collisions. The setup is an Express app with `express.json()` and a `POST /mcp` route, and each transport gets `sessionIdGenerator: undefined` and `enableJsonResponse: true`:

```typescript
import { StreamableHTTPServerTransport } from "@modelcontextprotocol/sdk/server/streamableHttp.js";
import express from "express";

const app = express();
app.use(express.json());

app.post('/mcp', async (req, res) => {
  const transport = new StreamableHTTPServerTransport({
    sessionIdGenerator: undefined,
    enableJsonResponse: true
  });

  res.on('close', () => transport.close());

  await server.connect(transport);
  await transport.handleRequest(req, res, req.body);
});

app.listen(3000);
```